**Does Anthropic's prompt guidance still cover Claude Haiku 4.5?**

*We haven't left Claude Haiku 4.5 yet. I assumed Anthropic's prompt engineering material only targets the newest releases, so is it useless to us?*

No, your model is in scope. Anthropic's "Prompting best practices" guide is the prompt engineering reference for current Claude models, a group that includes Claude Haiku 4.5 as well as Claude 4.6 and later models. One part gives model-specific guidance on where a single model behaves differently and what to change in your prompt. A second part holds general techniques: general principles, output and formatting, tool use, thinking, agentic systems, and capability-specific tips. The third part, migration considerations, explains what to change in prompts written for earlier generations.